**Q: Want to try a Claude Code setting in one repo, just for me, before pushing it on the team. Which file?**

Use the project local file, `.claude/settings.local.json`, inside that project. It applies only to you and only in that one project, and its two purposes are personal overrides for a single project and testing settings before you share them.

Claude Code applies it over the committed `.claude/settings.json`. If the team file sets `"model": "claude-sonnet-5"`, this local file changes only your sessions:

```json
{
  "model": "claude-opus-5-5"
}
```

One caution: Claude Code keeps the file out of git when it creates the file, but if you make it by hand, add it to `.gitignore` yourself.